About 223 pull requests opened by Claude from Slack threads since June, 134 of them merged, and a median of two hours between opening and merging: these were one startup's figures as of Anthropic's November 13, 2026 guide for startups. The company has Claude Tag in roughly 90 channels, used for support escalations, bug bashes, alert triage and quick feature building. It is NavigateAI, which makes AI copilots for construction field teams.